A developer on a fitness coaching app sees her agent's sandbox script rejected because it carries a key from the company's other Claude organization. A teammate suggests a quick swap: paste in a key from the organization that runs the agent and carry on.

She should turn the suggestion down. In Claude Managed Agents (beta), the Claude API rejects some calls from cloud sandboxes with `limited` networking, and Anthropic warns against replacing another organization's key with a credential from the session's organization, which is the organization that runs the session. The warning covers both API keys and access tokens.

The recommended fix leaves credential swapping out entirely. She finds the calls that the restrictions affect and moves them out of the sandbox. If one call can't be moved, she checks whether she can trust the organization that owns its credential.